**Claude replied with a polite "I can't help with that," and my server-side fallback never kicked in. Is it misconfigured?**

Probably not. When Claude declines in its own words, the Claude API returns 200 with ordinary text, and that never triggers fallback (retrying the request on another model). Fallback is triggered by one kind of decline only: a safety classifier's, which returns 200 with `stop_reason: "refusal"`. Even then, server-side fallback skips refusals in an excluded category.

Errors don't trigger it either. That covers a 400 from input or copyright validation, a 429 rate limit, a 529 overload, and a 500 server error. Look at the status code and `stop_reason` to see which case you hit.